# Sample handoff letter to a customer who owns their EFS bucket

After a platform on Claude Platform links an Enterprise Frontier Safeguards (EFS) workspace to a customer's own bucket, it has four things to tell that customer, and it needs their help with a test. This letter assumes a Google Cloud Storage bucket. For Amazon S3, drop the references to folders.

> Hello,
>
> Your workspace is created and your bucket is attached. Before we move your live traffic, we will send test requests through the workspace with your user profile ID. We need you to check your own folders in the bucket and tell us when new objects arrive.
>
> Please pass these points to whoever looks after the bucket.
>
> 1. **Safety Cases are yours to notice and answer.** Anthropic will not notify you when one arrives, so set up alerts for new files. You reply with a response file in your own folders. We cannot reply in your place.
> 2. **Objects may be delayed.** New objects can take time to appear, which applies to our test as well.
> 3. **Ask for more time early.** Each Safety Case has a 7-day response period. If you need longer, tell us before that period ends.
> 4. **Transcripts leave out parts of our setup.** You will not find our system prompt, tool definitions, MCP server definitions, or output schemas in them.
>
> We will start real traffic once you confirm that the test objects are there.

The fourth point describes Claude Platform specifically. The request for confirmation is in the letter because verification has two halves: the platform sends the test requests, and the customer is the one who inspects the bucket.